The tunnel page's 30-day warning in claude.ai counts down to the expiry of the last valid connect token or certificate authority (CA) of a Claude Enterprise MCP tunnel. It has three gaps. The server certificate is never included. Nothing shows while another install's token or CA lasts longer. And for the **Your own CA** option, whose CA must be replaced more than 90 days early, the warning comes too late.